Memory on an administrator's Model Context Protocol (MCP) server climbs every week as finished report jobs pile up, and one team regularly starts far more jobs than anyone else. He clears old entries with a manual script. SEP-1686 (Tasks, created 2025-10-20) lists resource management steps that receivers, the side running tasks, SHOULD take. They should enforce a limit on concurrent tasks per requestor and a maximum `keepAlive`, the time in milliseconds that results stay available after completion, so resources are not retained indefinitely. Both maximums should be documented. Expired tasks should be cleaned up promptly to free resources, and resource usage should have monitoring and alerting. SEP-1686 covers the experimental tasks feature in the `2025-11-25` specification; the draft specification moves tasks into the `io.modelcontextprotocol/tasks` extension (SEP-2663).